**Are agent teams supported in Claude Desktop? If not, what's the closest thing?**

No, agent teams belong to the Claude Code CLI and aren't available in Desktop. An agent team is a coordinated group in which Claude acts as team lead and hands out tasks to teammates from a shared task list.

Desktop's Code tab gives you two other ways to work. For multi-agent work contained in a single session, use dynamic workflows, which do run in Desktop. For coordination across sessions, Claude can directly message and manage your other sessions. If you specifically need the lead-and-teammates arrangement, run the CLI.